**Q: I remember the sworn sentence in the ip-legal plugin's DMCA notices covering both the copyright owner and someone acting for the owner. Have I got that right?**

You do. The takedown skill in the ip-legal plugin of anthropics/claude-for-legal adapts the statutory language into an accuracy and authority statement that works for either kind of signer:

"I swear, under penalty of perjury, that the information in this notification is accurate and that I am the copyright owner, or am authorized to act on behalf of the owner, of an exclusive right that is allegedly infringed."

This is the sixth and last of the §512(c)(3)(A) elements in the drafted notice, and the skill's gate before delivery stresses that it is a real sworn statement rather than a formality.